**Why trim context when the limit is far away**

An agent running on Sonnet 4.6 or Opus 4.6 may sit well below the 1M-token limit and still benefit from a smaller context. Two costs grow with the number of tokens present, regardless of how large the window is allowed to get. One is prefill latency. The other is weaker recall of information in the window as tokens accumulate, an effect known as context rot. Because both track contents rather than capacity, features of the Claude API like tool-result clearing and compaction stay useful long before the hard wall is reached.